Heartbeats, acknowledgments and stop requests for a work item all pass the same IAM check on Claude Models on Google Cloud (Anthropic managed). A self-hosted sandbox worker sends them as `POST` requests to the `/heartbeat`, `/ack` and `/stop` routes under `/v1/environments/{environment_id}/work/{work_id}`. That check also applies to updating the item with a `POST` to that path itself, and to asking for work with `GET /v1/environments/{environment_id}/work/poll`. All five actions need `environments.processWork`, which the Admin (`roles/claude.admin`) and User (`roles/claude.user`) roles include and the Viewer role (`roles/claude.viewer`) does not.